A publishing house's developer is writing a change report that lists each login Claude uses, which group it belongs to, and when it was last edited. He planned to record those details in a side file.

The Claude Tag API already returns them. Along with the fields that were sent (minus secrets), a Claude Tag Bundle credential in a response includes:

- `type`, always `bundle_credential`
- `id`, the credential's ID, starting with `apc_`
- `bundle_id`, the ID of its Bundle
- `read_only`, a boolean that is `true` for a read-only credential
- `created_at` and `updated_at`, RFC 3339 timestamps for when the credential was added and last changed

His report can group rows by `bundle_id`, key them by `id`, and sort by `updated_at`, using data from `GET /credentials`. The API is in beta and restricted to Claude Enterprise organizations.